Two custom skills in one workspace may carry the same explicit display name in Claude Managed Agents (beta), because uniqueness is not required. That name can run up to 255 characters. If the Skills API creation request supplies none, the skill takes its display name from `name` in the `SKILL.md` file that every custom skill directory contains. The optional field that holds an explicit value is `display_name`, written `DisplayName` in C# and Go and `displayName` in Java and PHP.